**Briefing: the layout of `analysis_markdown` in Clinical Trial Forecast**

*Subject.* `analysis_markdown` is the per-trial analysis document that Claude writes when following `trial_checklist_condense.md`, a prompt in the Clinical Trial Forecast skill from the anthropics/life-sciences repository.

*Raw material.* Claude reads all files under `analyses/{{nct}}/items/` along with the classification and `index_row` held in the registry summary `trials/{{nct}}.json`, where `{{nct}}` stands for the trial's NCT id. Every answered item has its own JSON file, which carries the question, the structured answer, `answer_markdown`, confidence, sources and gaps.

*Length.* The document is capped at 2,500 words.

*First line.* A title line comes first, with its parts in this sequence: NCT · acronym · asset (mechanism) · sponsor · phase · status.

*Middle.* The body is organized by worker group, one section for each, in the order given by the `{{group_titles}}` placeholder. A section is meant to be a tight narrative of what the items established. It includes numbers and citations, and it flags confidence in the cases where confidence is not high. Where the items produced tabular data, a short table goes with the narrative; the prompt's examples are arms/doses, endpoints, per-arm responder n/N, AE (adverse event) rates and discrepancies.

*Ending.* Three sections close the document, in this order:

- "Key facts", made up of 8-15 facts of one line each, with citations
- "Gaps and paper requests"
- "Adjacent findings"